The platform lead at a logistics firm has two teams, one working on AWS and the other on Google Cloud. Both want to try letting Claude drive a desktop, and she asks how one container knows which cloud to talk to.

In the Anthropic Computer Use Demo (anthropics/claude-quickstarts), an environment variable named `API_PROVIDER` selects the cloud provider. The AWS team adds this flag to `docker run` to use Bedrock:

```bash
-e API_PROVIDER=bedrock
```

The Google Cloud team uses this one for Vertex:

```bash
-e API_PROVIDER=vertex
```

The flag alone is not enough. Each team must also pass in credentials with appropriate permissions to use Claude on its platform: AWS credentials for Bedrock and Google Cloud credentials for Vertex. The demo's README shows how for both, with a profile or access keys on AWS and Application Default Credentials on Google Cloud.